**Connection failed** appears each time the developer of a car-repair estimate tool clicks **Verify** on the company's AWS key in the Claude Console. The policy came from an internal template that grants encrypt and decrypt to Anthropic's role with no conditions attached, which seemed generous enough.

For customer-managed encryption keys (CMEK) with AWS KMS, a missing condition is itself a cause of failure. The `AllowAnthropicCMEKCrypto` statement must keep its check on `kms:EncryptionContext:anthropic:org_uuid`, or verification fails. The statement should look like this:

```json
{
  "Sid": "AllowAnthropicCMEKCrypto",
  "Effect": "Allow",
  "Principal": { "AWS": "arn:aws:iam::915198916910:role/anthropic-cmek-client-us" },
  "Action": ["kms:Encrypt", "kms:Decrypt"],
  "Resource": "*",
  "Condition": {
    "StringEquals": {
      "kms:EncryptionContext:anthropic:org_uuid": ["<ORGANIZATION_UUID>"]
    }
  }
}
```

The developer replaces `<ORGANIZATION_UUID>` with the Anthropic organization ID, written without the `org_` prefix, and verifies again.